Someone who keeps sales data in HubSpot, Salesforce, Pipedrive, GoHighLevel, Zoho CRM or ActiveCampaign and wants to work with it from Claude can find a plugin for that purpose in the Claude marketplace. According to its listing, the plugin handles two kinds of work on a CRM (customer relationship management system): reporting and updating. Both run through Windsor.ai, and the plugin's name is Windsor.ai for CRM.